`message_start` and `content_block_start` are the opening Server-Sent Events of a Claude Messages API text stream. `message_start` carries a `message` object that includes the message `id`, which has the form `msg_...`. `content_block_start` opens a block and supplies its `index` along with a `content_block` object, whose text begins empty in this example:

```
event: message_start
data: {"type":"message_start","message":{"id":"msg_...","type":"message",...}}

event: content_block_start
data: {"type":"content_block_start","index":0,"content_block":{"type":"text","text":""}}
```